**Worked example: reading the valuation pages**

Pages 32-34 of the initiating-coverage skill's report template, in the equity-research plugin of Anthropic's anthropics/financial-services repository, hold the Valuation Analysis. They open with a methodology table in which discounted cash flow (DCF) analysis is weighted 50%, trading comparables 30% and precedent transactions 20%. Every method shows an implied value range and a weighted value, and these combine into a weighted average price target.

The DCF part first states four assumptions: revenue growth as a compound annual growth rate for 2025-2029, the terminal growth rate, the weighted average cost of capital (WACC), and the terminal-year EBITDA margin. Two of them, WACC and terminal growth, are the axes of the sensitivity table, shown in dollars per share in the template's example:

```
                        Terminal Growth Rate
WACC        2.0%      2.5%      3.0%      3.5%      4.0%
8.0%        $52       $55       $58       $62       $66
9.0%        $48       $51       $54       $57       $61
10.0%       $45       $47       $50       $53       $56
11.0%       $42       $44       $47       $49       $52
12.0%       $39       $41       $44       $46       $49
```

The center cell, 10.0% WACC with 3.0% growth, reads $50. Moving up one row to 9.0% gives $54, and moving right one column to 3.5% gives $53. The highest value is $66 at 8.0% and 4.0%; the lowest is $39 at 12.0% and 2.0%. The template marks the format as critical: it must be a two-way heat map, green for higher values, yellow for mid values and red for lower ones, with a source line beneath. Here $66 belongs at the green end and $39 at the red end.

A scenario table follows, reporting enterprise value, equity value and price per share for the Bear, Base and Bull cases.